If your encryption keys come from AWS KMS and Access Transparency (the record of Anthropic personnel accessing your data) is enabled workspace by workspace, the setup matches Enterprise Frontier Safeguards on Claude Platform on AWS. The program is in beta. An organization with several workspaces on that platform should expect Access Transparency to turn on separately for each, and should use AWS KMS for any customer-managed key.